Can a Claude Managed Agents agent be told not to reason, and can its reasoning be read from the event that reports it? Both answers are no. Thinking never switches off in Managed Agents, and an agent offers no `thinking` field to configure. What a developer can adjust is effort on the agent's model. The session does report that thinking took place, through a session event that carries no text, named `agent.thinking`.